**Typical runs are quick, the worst ones are not**

A freight broker's quoting agent on the Claude API got faster after a prompt trim and a move to a smaller model. Still, about one quote in a hundred drags on so long that the shipper leaves.

That slowest slice is p99, the 99th-percentile task time. Levers such as effort, model selection, trimming input tokens and turning thinking off shorten the typical task and its p90 (the 90th percentile), but none of them bounds p99. Limits, retries and hedges do that job.

Which of them fits depends on why the slow tasks are slow, so diagnosis comes first. The developer should pull the records of the slowest quotes and look for the cause: a loop that keeps calling tools, a reply that runs long, or a call that stalls. The lever is picked after that.